Hedged requests, limits and signals, and measures against stalls each match a different cause of a few very slow tasks on the Claude API, so the cause has to be found first. Limits and signals are for long work, and hedged requests (a second attempt sent at a deadline) are for variance. Stalls call for retry settings, rate-limit headroom and compaction moved off the user's path. A stop that fires costs an answer; a hedge adds a second attempt's cost for each task that reaches the deadline.